A developer with an idea for a hosted agent can be guided from a plain description of the job to a live test session on Claude Managed Agents. The guidance takes the form of an interview that presents a concrete configuration to react to instead of a long list of questions, with at most one batched follow-up for real gaps in the agent's design. The command that begins it is:

```
/claude-api managed-agents-onboard
```